Helen trains new hires at a commercial insurance brokerage. Each chat with Claude begins with her attaching the same product guides and typing, "Be formal, and answer as an underwriter would." When she forgets, the replies come back too casual and too generic.

A classic Claude project removes both chores. First, Helen uploads the guides to the project's knowledge base, which accepts documents, text, code, or other files. Claude uses that material to understand the context and background for the individual chats within that project.

Second, she defines project instructions, which are set for each project and further tailor Claude's responses. Hers can tell Claude to use a more formal tone and to answer from the perspective of a specific role or industry, here an insurance underwriter. The knowledge base supplies the background, and the instructions shape how Claude replies.